Seeing "(no output)" or "(truncated at 8000 chars)" in a bash result does not by itself signal failure in Anthropic's orchestration mode example (Python SDK, Claude API, `claude-opus-5-6`). The first marks a silent command and the second marks shortened text. The error flag turns True in two cases: the command exits nonzero, which adds an "(exit code N)" prefix, or it overruns the limit, which produces "command timed out after 60s". Text and flag come back as `(output, is_error)` from `run_bash`, example code that has no sandbox.

```python
except subprocess.TimeoutExpired:
    return f"command timed out after {BASH_TIMEOUT_SECONDS}s", True
```